The currency watch file of the claude-for-legal product-legal plugin, `references/currency-watch.md`, tracks areas of product and consumer protection law that change often, and it sets two usage rules. First, a launch review that cites a rule, effective date or enforcement posture should note: "This area moves — verify at [source]. See `references/currency-watch.md`." Second, whoever updates any entry is to update the last-verified date at the top of the file as well.